**The Anthropic API is stateless**

The Anthropic API does not store conversation history, and neither does Claude. Each request is completely independent of the ones before it, so Claude has no memory of earlier exchanges when a new request arrives. A question sent a moment ago and the answer Claude gave to it are both absent from the next call unless the application includes them again. Stateless, in this sense, means that no messages are kept between one API request and the next.